**How much Swift does device attestation for the Claude API take?**

No attestation code has to be written for an iOS or macOS app to authenticate to the Claude API with App Attest. The app needs the **App Attest** capability in Xcode and a registration in the Claude Console, and its Swift code passes the resulting client ID to `.appAttest(clientID:)`. That configuration lives in Claude Platform's library for Apple Foundation Models, named Claude for Foundation Models, which attests the device and renews tokens automatically. Expect possible API changes while this package is in beta; it runs on the OS 27 betas, and attestation needs a physical device.